Paralegals at Diego's firm often mistype company suffixes, writing LLC where the contract says Inc. He wants to know how a summary-based contract search copes before he builds one.

The Claude Cookbook guide "Summarization with Claude" shows one such case in its Python example of Summary Indexed Documents, a method that ranks documents by their summaries and answers from the top one. The query was "What contract is for the sublessor Apex Innovations, LLC?" over three subleases. The ranking step, which calls `claude-haiku-5-5`, produced:

```
Initial ranking: [('doc1', 8.0), ('doc3', 0.0), ('doc2', 0.0)]
```

The correct contract scored 8.0 and the other two scored 0.0. The clause-extraction step, which calls `claude-sonnet-5-5`, quoted the relevant passages and stated that the query appeared to contain an error, since the document names the sublessor as "Apex Innovations, Inc." Diego can try similar mistyped queries on his own contracts.